**We're about to hand Claude Desktop to the whole company through our own LLM gateway. It's a desktop app, so why would the gateway need any special vetting?**

In Claude Desktop on 3P (third-party), sessions in both the Claude tab and the Code tab run on Claude Code, and Claude Code sends their requests to your organization's LLM gateway. Whatever the gateway drops or rewrites changes how those sessions behave.

Check the gateway against each Claude Desktop gateway requirement before you roll the app out. The requirements cover the Messages API, prompt caching, streaming, usage fields, error forwarding, several header values, request content, MCP tool search and the Auto mode review. The Claude Code gateway compatibility guide lists the endpoints, headers and body fields that Claude Code uses.